**Writing an egress allowlist for a tunnel host**

An engineer drafting outbound firewall rules for a Claude Platform MCP tunnel needs to allow TCP 443 to `api.anthropic.com`, and both TCP 7844 and UDP 7844 to the tunnel edge. External access is only part of the picture. The host also has to reach at least one running MCP server, at whatever addresses the proxy configuration will list under `routes`. Together these make up the connectivity prerequisites for the Docker Compose install of MCP tunnels, which are in research preview.